`locationMetadataEnabled` is a boolean managed-configuration key in Claude Desktop on 3P, labeled "Location metadata" and available since version 20.10192.0. It allows Claude to use coarse location metadata, which means the user's time zone. Claude receives no city or region whether the key is on or off. The key is on unless set to `false`. While it is on, each user can switch it off for themselves in Settings → Privacy; when the administrator turns it off, users can't turn it on.